**An inactive toggle under Connector settings**

While working out why Claude's Chrome extension isn't connecting to the desktop app, a user may open the app's Connector settings and find the relevant toggle inactive. That symptom calls for action on the desktop app: Claude Desktop should be restarted or updated. The toggle in question is the one for Claude in Chrome.